Failed summaries cost tokens. When an application asks Claude to condense a conversation with on-demand compaction (Claude API beta `compact-2026-09-04`) and receives empty `content`, the attempt is billed anyway, with zero usage shown only where no call could be made. The reason for the failure is passed straight through: the response carries the same `stop_reason` that ended the underlying summarization call. Cost tracking should pick up such attempts from the place that records them, which is `usage.iterations`.